Diego administers cloud accounts for a regional newspaper. He wants to retire a headline-drafting agent from a terminal and wonders which credential the request expects. What he has on hand is an AWS access key ID, a secret access key and a session token.

Those three values are what Anthropic's curl example uses for the beta Archive Agent endpoint of Claude Managed Agents on Amazon Bedrock. The example authenticates with AWS Signature Version 4, AWS's request-signing scheme, through these options:

```bash
--aws-sigv4 "aws:amz:$AWS_REGION:bedrock" \
--user "$AWS_ACCESS_KEY_ID:$AWS_SECRET_ACCESS_KEY" \
-H "x-amz-security-token: $AWS_SESSION_TOKEN"
```

The `--aws-sigv4` value contains the region and ends in `bedrock`. The `--user` option joins the key ID and the secret key with a colon, and the session token goes in the `x-amz-security-token` header. Diego adds these lines to his POST to `/anthropic/v1/agents/{agent_id}/archive`.